**A fixed `"organization"` value in the organization response**

The string `"organization"` shows up in every `OrganizationInfo` object that the Claude API returns from `GET /v1/organizations/me`, regardless of which organization the API key is associated with. It labels the kind of object, so it does not identify a particular organization the way the ID does. This constant, which is also the default value, is carried in the field named `type`.

```json
{
  "id": "12345678-1234-5678-1234-567812345678",
  "name": "Organization Name",
  "type": "organization"
}
```